**Drawing a point from Claude on the original file**

A standard-tier Claude model looks at a 1075×1520 scan and reports the point (462, 700): 462 px right of the top-left corner and 700 px below it. Plotting those numbers on the scan misses, because they were measured on a 924×1307 copy. Multiplying by 1075/924 and 1520/1307 gives roughly (537.5, 814) on the original, which is rescaling. Uploading a 924×1307 version from the start avoids the arithmetic, which is pre-resizing. One of the two is needed whenever Claude would resize, since its coordinates refer to the resized image it processes.